**`uv.lock` after editing tau2-bench's `pyproject.toml`**

`uv.lock` becomes stale once tau2-bench's `pyproject.toml` is edited to work around `uv` resolution failures, for instance by narrowing `requires-python` or removing the `voice` extra. The τ-bench setup guide of Anthropic's "Picking the Right Model" workshop says to delete the stale lock file before re-running `uv sync`. It also says not to commit these edits, since they are local workarounds and not upstream fixes.